# Comparison: Bottom-Up Discovery and Top-Down Scale in Claude Cowork Rollouts

Anthropic's guide "Deploying Claude across your organization" summarizes its scaling pattern for Claude Cowork as "bottom-up discovery, top-down scale." The two halves differ in who acts and in what counts as progress.

| | Bottom-up discovery | Top-down scale |
|---|---|---|
| Who acts | Teams experiment, led by power users who mostly already use AI for chat and become the first pilot leads. | Administrators manage plugin marketplaces. |
| What happens | Power users surface use cases that matter to their function, without prescription from above. | What worked is provisioned org-wide, with version control and the ability to push improvements to everyone at once. |
| What shows progress | Champions, the early adopters, start writing their own skills. | Skills are shared across teams, new hires ramp on encoded workflows, and "how do I" support tickets decline. |

One number links the halves. The guide holds that hours saved are not the only signal of a working pilot, and it names the count of champion-authored skills at the end of the pilot as the leading indicator for the Scale phase.

That phase runs through Months 4-6. Its three actions are an admin-provisioned plugin marketplace, encoding pilot learnings as org-wide skills, and onboarding the next wave of users. In the guide's example, a finance plugin built by one team becomes the plugin that the whole finance organization runs. The guide says this approach gets tribal knowledge encoded and reused instead of lost when someone leaves, and that over time it is shared among teams.